# Code Review: A Hand-Edited Workflow Script

A teammate modified a Claude Code dynamic workflow, a JavaScript script in which `agent()` spawns one subagent and `pipeline()` runs one per list item. The target directory holds about 5,000 files.

```javascript
export const meta = {
  name: 'audit-src',
  description: 'Audit source files for missing auth checks',
}

const fs = await import('node:fs')
const files = fs.readdirSync('src')

const audits = await pipeline(files, file =>
  agent(`Audit ${file} for missing authentication checks.`, { label: file }),
)

return audits.filter(Boolean)
```

**Blocking: the import.** Any script containing `import()` fails before the run starts. The script also has no direct filesystem or shell access, so an agent has to list the files:

```javascript
const found = await agent('List every .ts file under src/routes/.', {
  schema: { type: 'object', required: ['files'], properties: { files: { type: 'array', items: { type: 'string' } } } },
})
```

Pass `found.files` to `pipeline()`. Library-dependent work goes into an agent's task in the same way.

**Blocking: the size.** One `pipeline()` or `parallel()` call takes up to 4,096 items. The runtime rejects a longer list with an error, since a silent cap would drop work without the script knowing. Separately, a run is limited to 1,000 `agent()` calls to prevent runaway loops, so one agent per file exceeds that limit well before 4,096 items. The replacement above narrows the scope to `src/routes/`.

**Your question about approving findings before fixes.** The script cannot ask you, because workflows take no mid-run user input and pause by themselves only for agent permission prompts and a usage-limit wait. Make the audit one workflow and the fixes another.

**Keep: uniform audit agents.** Agents in a run that match on model, effort level, agent type, tools, output schema, and working directory build the same tools-and-system-prompt prefix. One that starts after a sibling's response has begun reads that sibling's prompt cache on its first request.